**Cleaning up a test setup. The Terraform plan shows my `anthropic_skill` and `anthropic_workspace` being destroyed. Does that just drop the latest skill version?**

It removes more than that. In the Anthropic Terraform provider (`anthropics/anthropic`, beta), destroying an `anthropic_skill` deletes every version of the skill.

The workspace destroy is permanent. Destroying an `anthropic_workspace` archives the workspace for good and ends its API keys, so check what still uses those keys before you approve the plan.

Don't count on `deletion_protection` without checking: it is on by default, but not every resource type has it. What a destroy does to other types is described on the provider's behavior page and on the Terraform Registry.